Before most presentation tools in this Claude plugin can be used, an add-in has to be running inside PowerPoint, and that add-in is the auxi add-in. The condition belongs to Auxi, the Claude marketplace plugin for working on PowerPoint presentations through auxi. Adding the plugin to Claude provides the auxi connector and its skill, while the add-in running in PowerPoint is what most tools depend on.